Every knitting pattern that a yarn marketplace sends to Claude Platform turns out to hold nothing but its own file name. The PHP code looks reasonable:

```php
$file = $client->files->upload(file: 'cable-scarf.txt');
```

In the Anthropic PHP SDK, a plain string passed to `file:` on a Files API upload is taken as the file's contents. It is never opened as a path, so the stored file contains the characters `cable-scarf.txt` and none of the pattern. To upload what is actually on disk, open the file and wrap the handle with `FileParam::fromResource()`:

```php
use Anthropic\Core\FileParam;

$file = $client->files->upload(
    file: FileParam::fromResource(fopen('cable-scarf.txt', 'r'), contentType: 'text/plain'),
);
```

The Files API is out of beta, and `$client->files` works without a beta header on SDK 0.43.0 or later.